**Q: Mid-session lockdown, multiagent, Claude Managed Agents: what propagates to the other agents and what doesn't?**

Only the web domain lists propagate. In Claude Managed Agents (beta), when you update the tools of an existing multiagent session, new `allowed_domains` and `blocked_domains` lists on the web tools of the agent that the session runs also apply to every other agent. Each agent picks them up from its next turn.

The other agents' enabled tools and permission policies do not change. If one of them has `bash` on `always_allow`, it still does after the update. To change those settings, update each agent and then start a new session.

The session must be `idle` for a tools update, and the update replaces the whole `tools` array.